A developer building a cost dashboard for a coding assistant hard-coded one percentage for reused prompt content. After the assistant began using several Claude models, the dashboard stopped matching the invoices.

Prompt caching reads, which reuse content already written to the cache, are priced as a share of the base input price, and that share differs by model. It is 2.5% on Claude Fable 5.2, Claude Mythos 5.2, Claude Fable 5.1 and Claude Mythos 5.1. It is 5% on Claude Opus 5.6, Claude Opus 5.5, Claude Sonnet 5.6 and Claude Sonnet 5.5. Other models, including Claude Fable 5, charge 10%.

The dashboard needs a rate per model. On Claude Fable 5, 10% of $10 is $1 per million tokens. On Claude Fable 5.2, 2.5% of $8 is $0.20, and on Claude Opus 5.6, 5% of $4 is also $0.20.